The Bitsight MCP server connects Claude to an organization's Bitsight data and the full Bitsight API. The Bitsight listing in the Claude marketplace makes two statements about how Bitsight handles what passes through that server: "Bitsight does not store API responses and does not use MCP traffic to train AI models."